**Task budget: a token signal for the whole loop**

On Claude Platform, a task budget gives an agent loop one pool of tokens that every request in the loop draws from. The model watches the remaining amount count down and can plan its work around it. That makes it a signal, a count the model sees but that nothing enforces, in contrast to a stop imposed by code or the API. It fits loops that run unattended. Because it measures tokens, its effect on elapsed seconds is only indirect.